Five provider examples in the self-hosted sandboxes quickstart of anthropics/claude-quickstarts are started by webhook: `cloudflare-containers/`, `cloudflare-worker/`, `daytona/`, `modal/` and `vercel/`. They all run the same demo agent, a general assistant whose tools run in a sandbox hosted on a cloud provider, so the agent is declared only once. That single declaration is the Markdown file `webhook-demo.md`, whose full path is `managed-agents/self-hosted-sandboxes/webhook-demo/agents/webhook-demo.md`.